Should a wine-pairing assistant read only a handful of trusted vineyard sites, or read anything except a few low-quality ones? The developer of a restaurant app wants both rules at once on her self-hosted Claude Managed Agents server.

She has to choose one. `web_tools.allowed_domains` limits every agent on the server to the domains listed and their subdomains, so allowing a vineyard's domain also covers its shop subdomain. `web_tools.blocked_domains` blocks the domains listed. The two settings can't be combined. For a short set of trusted sources, the allowed list fits; for excluding a few sites, the blocked list does.

Adding either setting turns on the `web_search` and `web_fetch` tools, and the change must be applied. Neither list limits search queries: each query that an agent writes still goes to the search service that the inference provider uses.